Claude Mythos Preview, Claude Mythos 5, Claude Mythos 5.1 and Claude Mythos 5.2 retain thinking blocks from all earlier turns by default when an application sends them back to the Claude API. That default is shared by Claude Fable 5, 5.1 and 5.2, by Claude Haiku 5.5, by Claude Sonnet 4.6, 5, 5.5 and 5.6, and by Claude Opus 4.5, 4.6, 4.7, 4.8, 5, 5.5 and 5.6.